**Q: Agent on the Claude Messages API, Python. Do past `tool_use` and `tool_result` blocks each need a cache marker?**

They don't. One `"cache_control": {"type": "ephemeral"}` on the text block of the final user message incrementally caches the conversation before it, which includes earlier assistant `tool_use` turns and user `tool_result` turns. A second marker, on the last entry of `tools`, covers every tool definition.

```python
tools[-1]["cache_control"] = {"type": "ephemeral"}

messages.append({
    "role": "user",
    "content": [{
        "type": "text",
        "text": "Now open the rover document.",
        "cache_control": {"type": "ephemeral"},
    }],
})
```

Here `tools` is your list of tool definitions and `messages` is the history so far. On the following turn, move the conversation marker to the new final message and keep the tools marker where it is.